**I'm new to this. I just created a workspace with Enterprise Frontier Safeguards and picked our bucket. What's okay to send to it right now? I was going to replay a few real prompts to try it out.**

Hold off on the real prompts. For a new Enterprise Frontier Safeguards (EFS) workspace on Claude Models on Google Cloud (Anthropic managed), send only test requests with no sensitive data until your bucket selection takes effect. Before that point, Sealed Safety Data, the data that EFS is meant to write to the bucket you selected, might be placed in Anthropic-managed storage instead. Write throwaway prompts for the check, and leave real traffic on your existing workspaces. EFS is in beta.